Midway through his second listing tool, a developer at a bookshop notices that he is about to paste in the paging code from the first one. The login check is already sitting in both. He wonders whether two copies are enough to worry about in a small MCP server.

The Python guide in Anthropic's mcp-builder skill treats two as the threshold. Its wording is "NEVER copy-paste similar code between tools", and it says that similar logic written twice should be extracted into a function. It names pagination, filtering, field selection and formatting as common operations that should be shared, and it says authentication/authorization logic should be centralized.

For the bookshop server, the paging code moves into one function that both tools call, and the login check moves to a single place. These rules belong to the guide's requirement that code prioritize composability and reuse.